A travel-planning startup wants its assistant to read hotel and museum pages that customers paste in. The team has a quick chat feature built on single requests and a longer-running itinerary agent, and it hopes to avoid writing two separate page downloaders.

Anthropic's web fetch tool covers both. It lets Claude retrieve the full content of specified webpages and PDF documents. On the Claude API, Claude Platform on AWS, and Claude Models on Google Cloud (Anthropic managed), it is available for all models through both the Messages API and Managed Agents.

For the chat feature, the team adds a `web_fetch` tool to the `tools` list of the Messages API request:

```json
{"type": "web_fetch_20250910", "name": "web_fetch", "max_uses": 5}
```

For the itinerary agent on Managed Agents, web fetch belongs to the agent toolset and is on by default once that toolset is added.